**Test plan: four endings of a streamed Claude tool call**

Use these cases to check a client that sets `eager_input_streaming` to `true` on the Claude Messages API. That setting enables fine-grained tool streaming, where the API sends tool input in `partial_json` fragments without buffering or validating it. The "accumulated input" below is those fragments joined together, and the stop reason is the response's statement of why generation ended.

**Case 1: the input parses.** The client proceeds to run the tool. For a strict tool, it also confirms that the stop reason is `tool_use`.

**Case 2: the input is invalid or incomplete JSON.** The tool cannot be run, so the test asserts that it was not. The client reports the failure to Claude with a block of this shape:

```json
{
  "type": "tool_result",
  "tool_use_id": "toolu_01A09q90qw90lq917835lq9",
  "is_error": true,
  "content": "{\"INVALID_JSON\": \"<the unparseable input you received>\"}"
}
```

Verify that `is_error` is `true` and that `content` is a string holding the serialized `INVALID_JSON` wrapper.

**Case 3: the stop reason is `max_tokens`.** The token limit can be reached while a parameter is half written. The client should inspect the stop reason and take one of two routes: a retry with a higher `max_tokens`, or a repair of the partial input. Test whichever your application chose.

**Case 4: a strict tool call's block stays open.** The reporting in Case 2 does not apply. Assert two absences in the next request: no `INVALID_JSON` error `tool_result` for that call, and no trace of the open call itself.